The admin page of a karaoke-booth booking system should show the name of the company's Claude organization in its footer. The developer typed it in by hand and would rather fetch it with the admin token she just exported.

The organization info endpoint of the Claude Platform Admin API returns it. In the Python SDK:

```python
client = anthropic.Anthropic()

organization = client.organization.retrieve()

print(f"id: {organization.id}")
print(f"name: {organization.name}")
```

No credential appears in the code. The default client reads the `org:admin` access token from `ANTHROPIC_AUTH_TOKEN`, and the returned object exposes `id` and `name`.

Two conditions affect the run. `ANTHROPIC_API_KEY` must be unset in that shell, because while it is set the SDK uses the key and not the token. The exported token is also short-lived and isn't renewed in that variable, so 401 responses call for rerunning the `export` command.